**When `claude mcp add --web` exits without waiting**

`claude mcp add --web`, the Claude Code command that adds a remote MCP server to your claude.ai account as a connector, ends right away in two normal cases.

- It says `already connected` or `needs no sign-in from you`. No browser opens, and you only load the connector's tools.
- Claude ran it for you, its input or output was piped, or you're in a cloud session. It prints the link and what to click, then exits. Finish on claude.ai, then load the tools.

To load tools, run `/reload-plugins` or start a new session. The command needs v2.1.330+ (Pro, Max, Ultra) or v2.1.332+ (Team, Enterprise).